**Q: I get that I have gaps in my understanding of a task, but why would Claude be any good at finding them? And what should I tell it first?**

"A field guide to Claude Fable 5" (claude.com, July 6, 2026) gives three reasons. Its author says Claude Fable 5 can search a codebase and the internet extremely quickly, knows much more about the average topic than you do, and can iterate from failure faster, so it can help you uncover those gaps (the author's word is "unknowns") sooner. The author calls giving Claude context about your starting point the most important part of the process. Tell it where you are in your thought process, disclose your experience with the problem and the codebase, and let it work with you like a thought partner.